Devon's clinic-scheduling card mixes pill-shaped buttons, sharp-cornered boxes, and three different outline widths. To fit a whole week of slots, he also squeezed out nearly all the empty space. Testers say it feels cramped and foreign inside a Claude chat.

Both complaints are covered by the design guidelines for MCP Apps, the interactive interfaces that appear within Claude's conversational flow. For borders, an MCP App should use a limited set of corner radii and border thicknesses, which keeps it feeling native to the surrounding UI. For spacing, it should maintain generous padding and logical groupings, balance information density with readability, and adapt to viewport constraints.

Devon cuts his shapes and outlines down to a small, repeated set. He restores padding, groups the slots by day, and lets the layout adjust to the viewport's width so that it stays readable on a narrow screen.